Suppose a research agent gets search results back and should weigh their quality before issuing its next call. The developer can request that in plain language: tell Claude to reflect carefully on what the tools returned, work out the best next steps, plan and iterate on the new information, and only then act. Prompt wording can shape the thinking that precedes Claude's response in the same way. The reasoning that happens between tool calls on Claude Platform is known as interleaved thinking.